**`!fast off` doesn't restore the earlier model**

`@Claude !fast off` returns a Claude Tag session to standard speed, but it doesn't undo a model switch. If `!fast` had moved the session from another model, such as Sonnet, to an Opus model in order to run fast mode, the session keeps running on that Opus model afterward. Returning to the earlier model takes a separate step: ask Claude to switch models. You can check the result in the footer of any Claude reply, which names the session's model.